**Skill saves, folder access and scheduled tasks without a prompt**

On macOS and Linux, a user of Claude Desktop's Claude tab in a third-party (3P) deployment may see Claude save a skill, open a folder by path, or create, change or delete a scheduled task with no prompt. This happens in Auto mode, where those decisions go to the safety classifier. Two limits remain: managed `"ask"` and `"blocked"` policies are still honored, and scheduled runs keep asking before any creation, change or deletion of a scheduled task.